Request payload size on Amazon Bedrock has a ceiling of 20 MB, and Claude requests through `bedrock-runtime` are subject to it. The ceiling is measured in megabytes, separately from the model's token limit. A request carrying large documents or many images might therefore reach 20 MB first, while its token count remains under what the model allows.